**How much worse can answers get before a faster setup is rejected?**

*We're trying a smaller Claude model and a lower effort level to cut wait time. What score on our eval counts as passing if nobody set a threshold?*

In Claude Code's `/claude-api latency-optimize` workflow, the default quality bar for a change that can alter answers is no worse than today's score on your eval (your project's quality test), within normal run-to-run noise. If you've said a quality drop is allowed, a floor still applies. It is the number you gave, or the eval's passing score if you gave none. Faster changes that score lower are then reported with their score and time beside today's, and you pick what to apply. A project with no eval gets timings labeled "quality not checked".